**Citations in the Claude API: purpose and availability**

Citations is a stable Claude API feature that ties Claude's answers to documents you supply in the request. For each claim it supports, the response carries the exact passages behind it. A developer can use those passages to check an answer, and an application can display them to end users as sources.

The feature operates in three stages. First, you include documents in the request and enable citations on them. Three formats are accepted: PDFs, plain text documents and custom content documents, the last being documents made of content blocks that you define. Second, the API processes the documents by splitting them into chunks, the units that can be cited. Third, Claude answers, and its claims arrive with citations pointing back into those documents.

Model choice is not a constraint among current models, since every active Claude model supports citations. The feature has stable status on each of these platforms:

- the Claude API
- Amazon Bedrock, including bedrock-runtime
- Claude Platform on AWS
- Claude Models on Google Cloud, in both the Anthropic managed and the Google managed offerings
- Microsoft Foundry

Citations is also eligible for zero data retention (ZDR). That eligibility carries one qualification: restrictions apply to Covered Models.